Going from Claude Opus 5 to Claude Opus 5.6 spans two sets of prompting differences. Between Claude Opus 5 and Claude Opus 5.5, the changes concern tools for complex visual inputs, safeguard refusals, user-facing progress updates, prompts written for thinking disabled, and effort calibration. Between Claude Opus 5.5 and Claude Opus 5.6, they concern the detail and length of written work, research and long agent tasks, progress updates, effort, and safeguard refusals again. Anthropic describes the first set in "Prompting Claude Opus 5.5" and the second in "Prompting Claude Opus 5.6."